**Q: Does the Zoom plugin's RTMS client keep retrying forever when the socket drops?**

No, it stops after 5 attempts. The reconnection example for Zoom RTMS (Realtime Media Streams) in the Zoom plugin, part of Anthropic's knowledge-work-plugins repository, defines an `RTMSClient` class. On the WebSocket `close` event it reconnects with exponential backoff, waiting `Math.pow(2, this.reconnectAttempts) * 1000` ms, as long as the count is below the maximum of 5. A successful `open` resets the attempt counter to 0 and authenticates again.

```javascript
class RTMSClient {
  constructor(config) {
    this.config = config;
    this.reconnectAttempts = 0;
    this.maxReconnectAttempts = 5;
  }

  connect() {
    this.ws = new WebSocket(this.config.url);

    this.ws.on('close', () => {
      if (this.reconnectAttempts < this.maxReconnectAttempts) {
        const delay = Math.pow(2, this.reconnectAttempts) * 1000;
        setTimeout(() => this.connect(), delay);
        this.reconnectAttempts++;
      }
    });

    this.ws.on('open', () => {
      this.reconnectAttempts = 0;
      this.authenticate();
    });
  }
}
```